A developer already running Claude Opus 5.5 at `high` effort may ask what a further increase would return on coding work. In Anthropic's runs of September 19 to 20, 2026, on its SWE-bench Pro subset, the answer was a score about 1.4 points higher at 2.5 times the cost of `high`. The setting that produced it is `xhigh`. That result comes from only one run, so it has less repetition behind it than the `low`, `medium` and `high` results, which average two runs apiece.